The vault team emailed Sofia, a mobile developer, asking why her machine keeps requesting the same gateway key throughout the day. The requests come from the script that Claude Code runs to fetch her credential, and her keys last far longer than the gap between requests.

That script is her `apiKeyHelper`, the command that supplies Claude Code's credential for an LLM gateway (her company's proxy to the model provider). Claude Code caches the helper's output for five minutes by default and re-runs the helper after the cache lifetime elapses.

The lifetime is adjustable with `CLAUDE_CODE_API_KEY_HELPER_TTL_MS`, whose value is in milliseconds. For 15 minutes, Sofia sets:

```bash
export CLAUDE_CODE_API_KEY_HELPER_TTL_MS=900000
```

An elapsed cache lifetime is not the only trigger, since there are other cases in which Claude Code re-runs the helper.